Audio-guide scripts for a city museum are drafted with the Claude API. The developer plans to skip several model and effort combinations while hunting for a cheaper setup, and her manager asks what justifies skipping them.

She is running a model × effort staircase walk, a monotone path through a grid with tiers as rows and effort notches as columns. Two regularities support it. Within a row, cost rises with effort, which was measured in every row of both programs examined. At fixed effort, quality rises with tier, which held in every measured pair.

The second is the load-bearing assumption, and her written plan should name it. If a lower tier beats a higher one at the same effort on her scripts, the walk prunes the wrong cells. Catching that kind of error is part of the job of the registered confirm, the confirmation run committed to in the plan.